# How to deduplicate results with the knowledge-synthesis skill

A search across chat, email and documents often returns the same information several times. The knowledge-synthesis skill in Anthropic's enterprise-search plugin (repository anthropics/knowledge-work-plugins) gives Claude a procedure for merging these cross-source duplicates.

**Step 1: Check whether results concern the same thing.** The skill lists five signals:

- The text is the same or very similar.
- The author or sender is the same.
- The timestamps fall within a short window, meaning the same day or adjacent days.
- The results refer to the same entity, such as a project name, document or decision.
- One result points to another, with phrases like "per the email" or "see the doc."

**Step 2: Rule out cases that must stay apart.** Claude keeps results as separate items when a shared topic ends in different conclusions, when different people voice different viewpoints, when the information evolved meaningfully between sources (v1 versus v2 of a decision), or when the results represent different time periods.

**Step 3: Choose which version to prefer.** For true duplicates the skill sets an order. First comes the most complete version, the one with the fullest context. Second is the most authoritative source, so an official doc outranks chat. Third is the most recent version, with the latest update winning for information that is still evolving.

**Step 4: Merge.** Claude combines the duplicates into a single narrative item, with the most complete version serving as the primary text. It adds the unique details that each of the other results contributes, and it cites every source in which the information appeared.